Hannah leads a site reliability rotation and wants a safe first test of whether @Claude is looking at the right data. The README of the claude-tag-oncall plugin recommends starting with the handoff, the report produced when one oncall shift passes to the next, which the `oncall-handoff` skill builds. At the end of a rotation, Hannah asks @Claude to run it by hand once ("run the oncall handoff"). The outgoing oncall corrects the report, and the incoming oncall asks questions in the thread. The README's reasoning is that this is low risk and "shows quickly whether Claude is reading the right sources." After that trial, she asks @Claude to schedule it, for example "run the handoff every Monday 09:00", so it runs by itself at every rotation change.